**Q: `auto_include_builtin_models` is on, so Opus 5.6 should show up on our Claude apps gateway automatically, right? Requests keep getting rejected.**

No. Opus 5.6 and Sonnet 5.6 need explicit setup on the Claude apps gateway even with that setting on. Until the model is listed, requests for it return a 400 error saying that the model `is not in the operator's model allowlist`.

1. Run Claude Code v2.1.354 or later on the gateway server.
2. List the model by its built-in ID in the `models` block of `gateway.yaml`, ahead of any older Opus or Sonnet entries.
3. If an upstream's own list or a policy's `availableModels` list excludes the model, add it there too.

For Amazon Bedrock:

```yaml
models:
  - id: claude-opus-5-6
    upstream_model:
      bedrock: us.anthropic.claude-opus-5-6
  - id: claude-opus-4-8
    upstream_model:
      bedrock: us.anthropic.claude-opus-4-8
```